After changing Claude Code's accent to violet in a custom theme, a game developer notices that the spinner animation looks off: it pulses between her violet and a lighter color that doesn't belong with it.

The lighter color comes from a shimmer variant, a paired token that supplies the lighter shade in the spinner's animated gradient. When the animation looks mismatched, override the shimmer alongside its base token. Six tokens have one:

- `claude` and `claudeShimmer`
- `warning` and `warningShimmer`
- `permission` and `permissionShimmer`
- `promptBorder` and `promptBorderShimmer`
- `inactive` and `inactiveShimmer`
- `fastMode` and `fastModeShimmer`

She had set only `claude`, so she adds its partner to her JSON theme file in `~/.claude/themes/`:

```json
{
  "name": "Violet",
  "base": "dark",
  "overrides": {
    "claude": "#a78bfa",
    "claudeShimmer": "#ddd6fe"
  }
}
```

Claude Code reloads the changed file in her running session.